Lena's outdoor gear shop has a dry, friendly tone in its emails, and she worries that rewritten product names will sound like someone else wrote them or will be crammed with search terms.

Anthropic's `seo-ai-visibility` skill in the Small Business plugin addresses both worries in its catalog refresh. Before rewriting, Claude is told to read the shared voice profile, because product copy carries the store's voice as much as email does. Titles then follow a set order: what the product is, followed by the distinguishing detail. Brand, model, size and material go in where they matter to a buyer.

The skill's examples rule out both a bare SKU and keyword stuffing:

```
Bad:   HVAC-FLT-2025-B
Bad:   Best Premium High Quality Air Filter Furnace AC HVAC MERV 13 Cheap
Good:  MERV 13 Pleated Furnace Filter — 20x25x1, 6-Pack
```